**One request fell back, and now my new create requests seem to skip my primary model entirely. Is that a bug?**

It's probably sticky routing, a behavior of server-side fallback on the Claude API. It begins once a request falls back, whether that was a message thread create request or a request sent without `thread`. For about an hour afterward, create requests for the same conversation that include `fallbacks` might be routed directly to the fallback model, with no attempt on the model you named.

Two effects matter for message threads (beta). None of those turns get stored, so you can't continue from them. Each one that gets answered also restarts the hour, so the routing can last beyond the first hour while you keep sending such requests.